**How to turn a long analytics handbook into an Agent Skill**

Suppose a team has a 900-line handbook on querying its BigQuery data and wants Claude to use it as an Agent Skill, a directory whose entry point is `SKILL.md`. Pasting everything into that one file works against the guidance to hold its body below 500 lines for optimal performance. These steps restructure the material.

1. **Split by domain.** Leave an overview in `SKILL.md` and move the detail into separate files such as `reference/finance.md`, `reference/sales.md` and `reference/product.md`. This is progressive disclosure: Claude opens a reference file only when a request calls for it, and unread files consume no context tokens.
2. **Keep references shallow.** File references should go one level deep. Point to each reference file from `SKILL.md` instead of chaining one reference file to another.
3. **Fix the paths.** If the handbook has Windows-style paths such as `reference\finance.md`, change every backslash to a forward slash.
4. **Deal with dated material.** Remove time-sensitive information, or gather it under an "old patterns" section.
5. **Unify vocabulary.** Where different authors used different words for one thing, settle on a single term and apply it across all files.
6. **Sharpen examples and procedures.** Replace abstract examples with concrete ones, and rewrite procedures as workflows with clear steps.
7. **Account for packages.** List every package that the handbook's code needs in the Skill's instructions, and confirm that each is available. On the Claude API, Skills have no network access and cannot install packages at runtime, while claude.ai can install from npm and PyPI.

Finish by counting the lines in the `SKILL.md` body. If it is still at or above 500, move more detail out.